**My orchestrator has fallback configured. Doesn't that cover its subagents too?**

*We run several agents on Claude Fable 5 in a single session through the API. I figured that once one agent falls back to Opus 4.8, the session as a whole switches over.*

Both assumptions are mistaken. First, every agent's calls need their own fallback configuration, subagent calls included; a call that lacks it returns a refusal when Fable 5's classifiers block it. Second, fallback happens per agent. The agent that received the refusal moves to the fallback model, while the other agents keep running on Fable 5.

So a session can have one agent on Opus 4.8 and the rest on Fable 5. Don't treat one agent's fallback as applying to everything else in the session.